**The `beta:bedrock:*` commands of `ant`**

The `beta:bedrock:*` commands in `ant`, the official Claude Platform CLI, send their requests to `https://bedrock.{region}.amazonaws.com/anthropic`. An example is:

```sh
ant beta:bedrock:agents list
```

They run only on Amazon Bedrock. If some other credentials are in use, a `beta:bedrock:*` command stops before it sends anything and names those credentials. There is a single exception: `--base-url` passed on the command line, together with credentials that are sent to that URL.